`anthropic-cmek-client-us` is the IAM role through which Anthropic gets access to a customer's AWS KMS key under Claude customer-managed encryption keys (CMEK). The key policy names it as a principal by its full ARN:

```json
"Principal": {
  "AWS": "arn:aws:iam::915198916910:role/anthropic-cmek-client-us"
}
```

Use only the ARN that Anthropic publishes in its CMEK setup documentation. A role ARN delivered by email or chat should never go into the policy.